**Assignment required?** is the Microsoft Entra property used to limit who can connect to Claude's Microsoft 365 connector once the tenant has approved it. A Microsoft Entra administrator opens **Enterprise applications** in the Entra admin center and selects **M365 MCP Server for Claude**. Under **Users and groups**, they add the people or groups allowed to connect, then open **Properties** and set **Assignment required?** to **Yes**. The same steps are repeated for the second app, **M365 MCP Client for Claude**, with the same people and groups.